No secret appears in the Rust call that checks a Claude Managed Agents (beta) webhook, which has just two arguments, the raw request body and the request headers:

```rust
let event = client.beta().webhooks().verify(&body, &headers)?;
```

The secret reaches the SDK earlier, at the moment the client is built. `Client::from_env()` takes it from an environment variable, and the name of that variable is `ANTHROPIC_WEBHOOK_SIGNING_KEY`.